`workers_polling` in the Claude Managed Agents (beta) work queue stats counts self-hosted workers that polled in the last 30 seconds. If it stays at 0, check each case that applies. A worker with an environment key needs `ANTHROPIC_ENVIRONMENT_KEY` and `ANTHROPIC_ENVIRONMENT_ID` set on its host. A worker you wrote must send `Anthropic-Worker-ID` when polling, as only workers sending that header are counted. Read the value from operations tooling, outside the worker host (Python SDK):

```python
import os

import anthropic

client = anthropic.Anthropic()

stats = client.beta.environments.work.stats(os.environ["ANTHROPIC_ENVIRONMENT_ID"])
print(stats.workers_polling)
```